Setting up Enterprise Frontier Safeguards (EFS) for Claude Opus 5.6 on Amazon Bedrock starts with checking how data retention works for that model on Bedrock. EFS, a beta there, is normally live only after you connect your own Amazon S3 bucket. For Claude Opus 5.6, the bucket is unnecessary if AWS confirms that zero data retention is on for the model. Other models can't be assumed to share the exception, so ask AWS before using any of them without a bucket.